An event planner asks Claude to post a note to her team's chat, add a meeting to her calendar and then fill in a vendor's web form. She is curious whether it will take over her mouse for all three jobs.

With computer use enabled in Claude Cowork or Claude Code, Claude reaches for the most precise tool first. It starts with connectors, which are links to services like Slack or Google Calendar, so a Slack message or a Google Calendar entry goes through a connector when one is there. When no connector exists, as may be the case with the vendor's form, Claude can directly control the browser, mouse, keyboard and screen. It scrolls, clicks to open things and explores as needed. Anthropic says Claude always asks for the user's explicit permission first.